A pub-quiz generator needs a footer telling hosts how recent its questions can be, and the developer is unsure which of two published dates to print.

Each Claude model has both. The reliable knowledge cutoff marks the date through which the model's knowledge is most extensive and reliable. The training data cutoff describes the broader range of data that was used. For a promise about dependable knowledge, the reliable knowledge cutoff is the one that fits.

For the latest models the two dates coincide:

| Model | Both cutoffs |
| :-- | :-- |
| Claude Fable 5.2 | June 2026 |
| Claude Haiku 5.5 | June 2026 |
| Claude Opus 5.6 | October 2026 |
| Claude Sonnet 5.6 | October 2026 |

A quiz built on Claude Haiku 5.5 would print June 2026, and one built on Claude Sonnet 5.6 would print October 2026.